A help-desk product stores Slack's own IDs on every ticket. To show Claude's configuration beside a ticket, its Go backend needs the ID that Claude Tag uses for the same channel, and the developer was about to download every channel and search locally.

The Claude Tag API (beta, Claude Enterprise organizations only) does this lookup through filters on its list requests. List Slack Workspaces accepts `slack_workspace_id`. List Slack Channels requires `slack_workspace_id` and also accepts `slack_channel_id`, so sending both targets one channel.

The parameter names differ in some SDKs:

| SDK | Workspace filter | Channel filter |
| --- | --- | --- |
| Java | `slackWorkspaceId` | `slackChannelId` |
| PHP | `slackWorkspaceID` | `slackChannelID` |
| C#, Go | `SlackWorkspaceID` | `SlackChannelID` |

The Go backend passes `SlackWorkspaceID` and `SlackChannelID` to List Slack Channels and takes the ID from the returned item.